Systematic transformation is Anthropic's name for one way teams apply Claude Code to code modernization. It means transforming legacy codebases systematically while maintaining business continuity. Anthropic states that Claude Code preserves critical business logic, the rules in the code that govern how the business operates, while it modernizes the code to current frameworks.